The `output_config.effort` levels `low`, `medium` and `high`, which scale thinking and tool-call depth on Claude API models that expose the parameter, formed a nearly flat curve for research and knowledge work in Anthropic's runs. `medium` equaled the accuracy of `high` at noticeably lower cost, and `high` added nothing measurable. `low` surrendered a few points and cut cost per task by a third to a half. Lower levels are also faster. These results are directional, and curves differ by model and workload.